**Same structure for every sublease summary**

Six headings, bullets under an XML header such as `<parties involved>`, and the words "Not specified" for details the agreement does not explicitly state: these are the instructions that shape each sublease summary in the Claude Cookbook guide "Summarization with Claude". They come from the prompt inside the Python method `_generate_legal_summary`, which builds the summary index used for ranking documents. The prompt lists the aspects this way:

```
1. Parties involved (sublessor, sublessee, original lessor)
2. Property details (address, description, permitted use)
3. Term and rent (start date, end date, monthly rent, security deposit)
4. Responsibilities (utilities, maintenance, repairs)
5. Consent and notices (landlord's consent, notice requirements)
6. Special provisions (furniture, parking, subletting restrictions)
```